piano-lesson-plan, a skill in the Sight Reading plugin for Claude, plans a piano lesson for a student along with the week's practice. It is not tied to particular repertoire and works for any piece. Its inputs can include what the teacher says about the student and the problems, or an attached score supplied as MusicXML or PDF.